**Calling `setManualFiatValue` in TRES**

`setManualFiatValue` sets the fiat value of a TRES sub-transaction. The `tres-invoice-bill-matching` skill in the TRES Finance plugin for Claude Code calls it like this, and only if the user opted in:

```graphql
mutation AlignFiat($id: String!, $newFiatValue: String!, $currency: String) {
  setManualFiatValue(id: $id, newFiatValue: $newFiatValue, currency: $currency) { success }
}
```

According to the skill, `id` is the sub-transaction ID, `newFiatValue` is the invoice or bill `origAmount` as a string such as `"123.45"`, and `currency` is `"usd"`. A "locked period" error means the accounting period containing the transaction is closed; Claude is told to surface that to the user and not force it.